A developer maintaining an investigations dashboard for a retailer has a chat ID saved from an old report. An analyst wants to reread that claude.ai conversation, but the dashboard cannot retrieve it.

In a Claude Enterprise organization, chat, file, and project content is kept for as long as the organization's retention policy allows. Some chats are hard-deleted, which happens in two ways: through the Compliance API itself, or after the organization's retention window expires. The Compliance API cannot retrieve a hard-deleted chat.

That differs from a user deleting a chat in claude.ai. In that case the API still lists the chat, with `deleted_at` populated and an empty `name`, and returns its messages without content. The developer should check whether the old chat outlived the retention window or was removed by a Compliance API delete call. Chats the dashboard will need later have to be fetched before either happens.